Every month someone on Olu's analytics team types the name of a retired reporting table when their warehouse's MCP server asks, inside Claude Code, where to write results. Olu then spends an afternoon cleaning up. He wants such an answer stopped before the server ever gets it.

An `ElicitationResult` hook in Claude Code does this. It runs after a user responds to an elicitation, meaning an MCP server's request for input, and it can block the response. Olu's script reads the submitted values from the input's `content` field. When it finds the retired name, it exits 0 and prints:

```json
{
  "hookSpecificOutput": {
    "hookEventName": "ElicitationResult",
    "action": "decline"
  }
}
```

The MCP server receives `decline`, without the user's values. For any other table name the script prints nothing and exits 0, so the response goes through unchanged.